The Justworks Official MCP Server is a Claude marketplace listing whose tagline puts company data first among the Justworks data it makes accessible in Claude. Its tools, the named operations it offers to Claude, include these for the company and the account:

```
get_company
get_company_business_info
list_company_custom_fields
list_subscriptions
get_session
```

Three of the five have "company" in their names.